# Size limits and scanning for skills served over MCP

An MCP server can give Claude skills through the MCP Skills extension. The server answers `skills/list` with one entry per skill, and each skill is a folder that holds a `SKILL.md` file and any supporting files. Those skills load in supported Claude Code setups and in eligible Claude chats that use the server as a connector. Three limits apply, each at a different level.

| Level | Limit |
|---|---|
| The skill list | 100 skills and 512 KiB per server |
| One skill | 512 files and 16 MiB |
| `SKILL.md` | 1 MB, with 32 KiB of frontmatter as JSON |

The first two rows each pair a count with a size, and a server has to meet both. A list of 80 skills is under the count but is still too large if it exceeds 512 KiB. The frontmatter, which holds fields such as `name` and `description`, is measured in its JSON form.

Some skills also go through a scan. Anthropic scans the skills of directory connectors. It also scans the skills of custom connectors in Enterprise organizations that have security scanning turned on.

Scanning works per version. A skill gets a new version whenever its developer changes, adds, or removes a file. The scan starts when Claude tries to load that new version, and it fetches the listed files from the MCP server. Until the scan finishes, which can take several minutes, Claude can't load the version. The scan can also block the version. Scanned skills have further limits on fetch time, file types, and paths in addition to the three above.